A head of research reads a trainee's draft: ten neutral bullets, with a takeover bid sitting eighth, below several small broker comments. Three of the guidelines that the morning-note skill gives Claude address these faults. The skill is part of the earnings-reviewer plugin in Anthropic's anthropics/financial-services repository. It tells Claude to be opinionated, on the view that "morning notes that just summarize news without a view are useless". It tells Claude to lead with the most important thing and not bury the headline. It also asks for a distinction between actionable events, such as earnings and M&A (mergers and acquisitions), and noise, such as minor analyst notes and non-events. Under those rules the takeover bid moves to the top with a stated view, and the small broker comments are treated as noise.